**Warning: `ANTHROPIC_API_KEY` and `ANTHROPIC_AUTH_TOKEN` are both set (PHP and Ruby)**

```text
Anthropic: ANTHROPIC_API_KEY and ANTHROPIC_AUTH_TOKEN are both set. Using ANTHROPIC_API_KEY.
```

This message comes from the Claude API PHP and Ruby SDK releases for API version `2026-10-21`, when a client is built with no credential and both variables are set. The client uses the key and holds no token: the `authToken` property is empty in PHP and `client.auth_token` is `nil` in Ruby. It appears once per process. PHP writes it with `error_log()`, which on a web server means once for each request. Ruby writes it to standard error through `Kernel#warn`. Unsetting the variable you don't use stops it.